**Cowork activities with no previous or current value**

Code that parses the Claude API's compliance feed (`GET /v1/compliance/activities`) cannot expect `previous_value` and `current_value` on every Cowork setting change. The Cowork Agent activities have them as optional fields, but changes to "Act without asking" mode, "Auto" mode and the browser pane are limited to `type`, `actor`, `id`, `created_at`, `organization_id` and `organization_uuid`. For those, the `type` shows the direction of the change: it is `org_cowork_act_without_asking_mode`, `org_cowork_auto_mode` or `org_cowork_browser_pane` followed by `_enabled` or `_disabled`.